A salary band for an open role needs HR or legal sign-off, and Claude is instructed to point this out to the user. The band is requested only in the sense of taking it if the user has one. Both instructions sit under the compensation range field of the role intake, which is Phase 1 of the job-post-builder skill in the Small Business plugin by Anthropic.